A limit of `max_tokens=1024` looks large for a sentiment classifier whose answer is one word, but the visible label is not the only thing that the limit has to cover. In a Message Batch of positive/negative/neutral classification requests, that headroom is there for the model's thinking, which is on by default and is counted within `max_tokens`. The model that behaves this way is Claude Haiku 5.5, identified in requests as `claude-haiku-5-5`.